Before a chess-training app explains an endgame, its developer wants the model, `claude-opus-5-5`, to ask a stronger model for the plan every single time. Compelling that call through the request settings gets rejected.

The second opinion comes from the Claude API advisor tool (beta, header `anthropic-beta: advisor-tool-2026-03-01`), where the request's model is the executor. Forced `tool_choice`, which obliges a model to call a tool, is rejected by these executors: `claude-opus-5-6`, `claude-sonnet-5-6`, `claude-opus-5-5`, `claude-sonnet-5-5`, `claude-fable-5-1`, `claude-mythos-5-1`, `claude-fable-5-2` and `claude-mythos-5-2`. On them the advisor call can only be encouraged.

The developer keeps a valid tool definition and drops the forcing:

```json
{"type": "advisor_20260301", "name": "advisor", "model": "claude-fable-5-1"}
```

The instruction then moves into the prompt, along the lines of "Call the advisor for a plan before you explain any endgame position."